**Decision guide: the criteria behind Workato's choice of Claude**

Workato, a company that connects AI agents to enterprise applications, selected Claude on grounds of performance and trust, according to Anthropic's case study. A team weighing a similar choice can ask the questions that Workato's account answers. These are Workato's own observations, and most of them refer to Claude without naming a model version.

1. **Does the model keep track of a complex workflow?** Chief Technology Officer Adam Seligman said Workato found Claude "exceptional at maintaining context across complex workflows."

2. **Can it be trusted with sensitive actions?** Seligman called Claude "one of the few models we trust to handle sensitive, enterprise-grade actions safely," and he singled out financial approval and work with Workato Enterprise MCP servers, the managed connections between Claude and business systems.

3. **Does it handle structured output and large projects?** Workato's team observed that Claude could both generate and interpret diagrams, mockups and summaries. The team also noted that large projects can cause other models to time out or lag.

4. **How should the connections be designed?** Workato's particularly effective approach was to build MCP servers specialized for a business function, such as a Customer Success server that efficiently accesses four linked applications. The case study says this keeps token usage low and maximizes Claude's performance, where many application-specific integrations would overwhelm the context window.

5. **Does the benefit spread across the workforce?** Here Seligman named products: "Claude Sonnet and Claude Code have really changed the way every employee works, from more seamlessly engaging customers to how we deliver new products."